**Reading the spawn-script Dockerfile line by line**

The example Dockerfile for a Claude Managed Agents (beta) spawn-script sandbox adds the `ant` CLI to a base image of yours, which must provide `/bin/bash`. `curl` appears only in the build, where the release is unpacked into `/usr/local/bin`. A `TARGETARCH` of `arm64` selects the `arm64` build, and any other value selects `amd64`.

```dockerfile
FROM your-base-image
ARG ANT_VERSION=2.24.0
ARG TARGETARCH
RUN ARCH=$([ "$TARGETARCH" = "arm64" ] && echo arm64 || echo amd64) && \
    curl -fsSL "https://github.com/anthropics/anthropic-cli/releases/download/v${ANT_VERSION}/ant_${ANT_VERSION}_linux_${ARCH}.tar.gz" \
 | tar -xz -C /usr/local/bin ant
WORKDIR /workspace
VOLUME /workspace
ENTRYPOINT ["ant", "beta:worker", "run"]
```